**Is the Claude Security plugin supposed to be my whole security setup, or one piece of it?**

It is one piece. The Claude Security plugin for Claude Code is the deep-scan layer in a defense-in-depth stack, meaning several tools that each examine code at a different stage. Four others sit alongside it: the security guidance plugin, which checks code as Claude writes it; Code Review, which reviews pull requests on Team and Enterprise plans; the managed Claude Security product, which monitors connected repositories on the Enterprise plan; and the static analysis and dependency scanners your team already runs in CI. The plugin's own job in that lineup is the multi-agent vulnerability scan of a repository or a set of changes.